**When an edited plugin MCP configuration takes effect**

A developer who changes a Claude Code plugin's Model Context Protocol (MCP) configuration needs to restart Claude Code for the change to apply. No manual step is needed to launch the servers themselves, because enabling the plugin starts them, and a connection exists before any of their tools is first used. This account of automatic startup and the required restart comes from mcp-integration, a skill in the plugin-dev plugin of anthropics/claude-plugins-official.